Imagine `search_database` returns an error during an automated Claude agent run, and you want to end the run or deal with the problem in your own code before Claude sees the output. You can stay on the SDK tool runner (beta) for this, since it allows a look at each tool result ahead of its return to Claude. The helper that provides the look is named `generate_tool_call_response()` or `generateToolResponse()`, depending on the SDK.